**Questions and answers: custom templates in the clinical-trial-protocol skill**

*Can a team's own protocol template be used?*
Yes. In the clinical-trial-protocol Claude Code skill, from Anthropic's anthropics/healthcare repository, the Step 2 subskill ("Clinical Protocol Foundation") looks first for a template that the user provided in Step 0, ahead of anything in the `assets/` directory.

*How does Step 2 know that one was provided?*
It tells Claude to read `waypoints/intervention_metadata.json` and inspect `user_provided_template.provided`. A value of `true` means that a custom template has been supplied.

*Is the file checked?*
Claude is instructed to confirm that the file at `user_provided_template.file_path` exists and is readable. The file is used as the template if it is valid, and the message "✓ Using custom template: [file_name]" is displayed.

*Where is the decision recorded?*
It goes into the same metadata file, in two fields:

```json
{
  "protocol_template": "[user-provided-path]",
  "template_source": "user_provided"
}
```

For a template taken from the directory instead, `protocol_template` is `assets/[name].md` and `template_source` is "directory".

*What must carry over from the template word for word?*
The subskill marks one item as critical: the exact Table of Contents structure has to be extracted from the template and included verbatim in the generated protocol, placed after the title page. The subskill also prints a table of contents with the instruction to use it exactly, and its first entry is the Statement of Compliance.